A product manager at a meal-delivery startup has room in this sprint for a few security fixes and needs to know what the label beside each bug is ranking. The bugs came from a scan by the Claude Security plugin for Claude Code, whose report, `CLAUDE-SECURITY-RESULTS.md`, follows rules set in the plugin's `report-spec.md`. That spec defines severity as exploitability and impact, and keeps it apart from confidence, which records uncertainty separately.

The four levels are:

- CRITICAL: severe impact with nothing in the attacker's way.
- HIGH: severe impact behind one real hurdle.
- MEDIUM: bounded impact, or serious impact behind several conditions.
- LOW: limited impact and demanding exploitation.

A HIGH label therefore tells her how bad an attack would be and how much stands in front of it. It says nothing about how sure the scan is that the bug exists.